**Why `/notes-archive/todo.md` is missing from a filtered list**

Both `/notes/todo.md` and `/notes-archive/todo.md` start with the characters `/notes`, yet a listing scoped to `/notes/` returns only the first. Claude Managed Agents compares complete path segments when it filters the memories in a memory store (beta), and `notes-archive` is a different segment from `notes`. The parameter doing this directory scoping on `GET /v1/memory_stores/{memory_store_id}/memories` is `path_prefix`, and it requires a trailing `/`.